**The `instructions` field as a skill pointer**

An MCP server's `instructions` field MAY name specific skill URIs for the agent to use, under SEP-2640 (Skills Extension, created 2026-04-23, status Final). A skill here is an Agent Skill, a directory with a `SKILL.md` served as MCP resources. The host needs no discovery machinery for this route, since the URI is simply present in the model's context and can be read with the standard `resources/read` method.